After inheriting a colleague's accounts, a renewals manager must work out what was promised to a longtime client. No product manual records that; it lives in notes and conversations.

Two of the five source tiers in the customer-research skill, part of Anthropic's customer-support plugin, cover this material. Tier 2 is organizational context. It includes CRM notes (account notes, activity history, previous answers, opportunity details), the support platform if connected (previous resolutions, known issues, workarounds) and meeting notes (previous discussions, decisions, commitments). Tier 3 is team communications. It includes chat, where Claude searches relevant channels to see whether teammates have discussed or answered the topic, email for previous correspondence, and calendar notes such as meeting agendas and post-meeting notes. A commitment recorded in meeting notes counts as Tier 2, and one mentioned in an email counts as Tier 3.